A warehouse inventory assistant opens conversations without trouble, but every second message fails with a 400. The developer's request builder serializes one struct for all calls. On follow-ups she had blanked the system prompt and tool list, so the body goes out with:

```json
"system": null,
"tools": null
```

Her app uses message threads, the beta Claude Messages API feature that stores a conversation on the server. A continue request, the kind with `"thread": {"type": "continue", "previous_message_id": "<previous response id>"}`, must leave out `system` and `tools`. Sending either one returns a 400, and a `null` value counts as sending it.

She needs the two keys to be absent from the JSON, so her serializer has to omit them on continue requests. Both fields belong on create requests (`"thread": {"type": "create"}`), which includes the new create request used to replay a conversation after `thread_not_found`.